The Anchor Activity section of the math teacher plan in the `k12-lesson-differentiation` skill (anthropics/k12-teacher-skills) covers the standard-aligned task for early finishers. It pulls in the shared block:

```
from_shared: anchor_activity
```

That block is the same student-facing task printed on every worksheet. The plan then adds one teacher-only line explaining when to deploy the task and why it requires mathematical reasoning.